Chat interfaces built on Claude Managed Agents may display a user's message optimistically, drawing it locally before the session echoes it. Linking that local copy to its server-side event is left to the application. Commonly the client either reads what `events.send()` returns or pairs messages in first-in, first-out (FIFO) order, and so arrives at the server-assigned `event.id`.